**On my ultrawide monitor, Claude's paragraphs in Claude Code stretch across the entire window and I lose my place reading them. Can I narrow the text without shrinking the terminal?**

Yes, through the `maxProseWidth` setting. Left alone, Claude Code lets each line of prose in Claude's responses run the full width of the window, which is why a wide terminal gives you such long lines. Add `maxProseWidth` to your Claude Code settings, and the prose wraps at a set number of columns instead of at the window's edge. Your terminal can stay as wide as it is.